Zocdoc's listing in the Claude marketplace describes the service's reach with three numbers. It claims 250,000+ doctors, 200+ specialties and 20,000 insurance plans. The listing ties these figures to what the plugin is for, saying that with this coverage "you can find the right care and get seen sooner."